**Near-miss review: the CA that cluster 2 had not moved to yet**

*Illustrative scenario.* An administrator was removing cluster 1 from a Claude Enterprise MCP tunnel that also ran on cluster 2. Each cluster held an install of the tunnel stack, and a certificate authority (CA) replacement was underway. Cluster 2 still used the old CA and had yet to move to the new one.

**What almost happened.** The draft plan stopped cluster 1 first and then asked an Owner to revoke every fingerprint associated with it. Revoking the old CA would have failed cluster 2's requests immediately, until an Owner added the CA again or the team replaced it. Revoking the new CA would have removed the one that cluster 2 still had to adopt.

**What the reviewer corrected.**

*Order.* Three checks precede any shutdown: recording fingerprints, moving the CA (only when a first host leaves and added hosts stay, which didn't apply here) and testing a remaining install. Stopping, token revocation, CA revocation and credential deletion follow in that sequence.

*Coverage.* The fingerprint is printed for every install of the tunnel, each with its own name and cluster context on Helm or its own deployment directory on Docker Compose. Stopped installs count, as do installs that share a cluster or host.

*Mid-replacement entries.* An install partway through a replacement is recorded with the old fingerprint from existing records plus any new one printed. The record also takes a CA still served after a return to the old CA or by an install that prints nothing.

**Outcome.** Both CAs were left in place. Only cluster 1's other fingerprints, had there been any, would have gone to the Owner for revocation under **Certificates**.